**How one extra word causes a full reprocess**

A first request to Claude on Amazon Bedrock begins "Summarize this", and Claude's work on it is cached. The follow-up begins "Please summarize this". The saved work goes unused, and Claude processes the whole request again from the start. The cause is the matching requirement of prompt caching: everything ahead of the cache point (the `cachePoint` part that bounds what is stored) must be exactly the same as before, so even a small edit there breaks the match.